Routing streamed text to the right block in a Claude Messages API web search response means reading `index` on each delta event while tolerating events that lack one. In Anthropic's Claude Opus 5.6 example, a `ping` with no `index` landed in the middle of the opening sentence, just before the final ".". The text before the search (index 0) and the text after it (index 3) both began with a `content_block_start` containing `{"type":"text","text":""}`. Their words then arrived in deltas of type `text_delta`.